**Q: What does the JSON for pushing projects to users look like in Claude Desktop on 3P? I just need the shape.**

The key is `managedProjects`, and its value is an array. An entry describes one project with an `id`, a `name`, a `description`, and `instructions` for Claude:

```json
{
  "managedProjects": [
    {
      "id": "release-notes",
      "name": "Release notes",
      "description": "Draft release notes in the company's format",
      "instructions": "Write one short paragraph for each change, and name the team that made it."
    }
  ]
}
```

This works in Claude Desktop on third-party platforms (3P) 20.10192.0 or later. Earlier versions don't recognize the key, so update your devices before you add it. Each user then receives a copy of the project under **Projects**.